**We tag releases of our Claude Code plugin marketplace. Can I add it at a specific tag, and does that work if the repo lives on GitLab instead of GitHub?**

Yes to both. With `/plugin marketplace add`, you give a GitHub repository as `owner/repo` and a git repository on any host as its full clone URL. Append `#ref` to either form to pin a branch or tag:

```text
/plugin marketplace add your-org/plugins#v1.2.0
/plugin marketplace add https://gitlab.example.com/your-group/your-marketplace.git#v1.0.0
```

The first line pins the GitHub repository to the `v1.2.0` tag. The second pins a repository on a GitLab host to `v1.0.0`.